The social-content-engine skill in Anthropic's Small Business plugin treats one approved design as the feed for several placements. When the same content is needed on another channel, the skill says to resize the approved asset rather than generate a new one. It gives two reasons: resizing costs a fraction of the quota, and it keeps the campaign visually consistent.